The backend API layer, in the Zoom Phone architecture from the partner-built Zoom plugin for Claude, is the component that the CRM web app connects to. The CRM web app is the layer that bridges events from the Smart Embed iframe and holds UI state. On the link between the CRM web app and the backend, the plugin's phone skill marks one rule: "OAuth token on server only". The plugin lives in Anthropic's knowledge-work-plugins GitHub repository.